**Q: With the Scapegoat plugin installed, Claude can't push or run terraform apply without my go-ahead. Correct?**

Correct, going by what the plugin's listing in the Claude marketplace says. Scapegoat includes a guard that blocks four kinds of action until you type yes: commits, pushes, `terraform apply` and remote writes. The block is conditional, so the actions are held until you give that confirmation. A commit falls under the guard just as a push does, even though you only asked about pushes and Terraform. This guard is separate from a second one in Scapegoat, which refuses edits that cross one of the plugin's hard lines.